Six study tools are listed on the screen, and a part-time student with one free hour asks which to try first. The law-student plugin in Anthropic's claude-for-legal repository ends the capability list of its cold-start-interview skill with a recommendation: run the case-briefing skill on the next case she has to read.

```
/law-student:case-brief
```

That skill takes an opinion and produces a brief in the format the student uses for class. The reason given for starting there is that "it'll tell you whether the brief format matches how you actually study." If she would rather not begin with a brief, the suggestion includes an alternative: "Or tell me what's on your plate and I'll pick."